**Questions and answers about the Capital Group plugin for Claude**

*Whose views does the plugin deliver, and on what subjects?*
The content is Capital Group's. It covers the firm's insights on equities and fixed income as well as on markets and economies. Capital Group's perspectives on how portfolios are constructed, on current events and on emerging opportunities come with it.

*What can a user do with the Outlook?*
Capital Group's Outlook is twice-yearly. A user of the plugin can explore it and afterward ask follow-up questions, going deeper into themes, opportunities and risks.

*Are charts only for viewing?*
No. Users can download Capital Group's client-ready charts as well as view them. The plugin's listing in the Claude Marketplace presents the charts as support for storytelling and as a way to help clients make better investment decisions. That benefit is the listing's own claim.

*How many tools does the plugin list, and what are they called?*
There are three. Their exact names are `research___knowledge_search`, `research___knowledge_get_document` and `research___knowledge_get_image`.

*Does a user need anything in order to use it?*
Yes. The plugin requires a Capital Ideas Pro account with Capital Group.